**I assumed that listing a Skill under `container` was all the setup the Claude Messages API needed. Can I leave `tools` out?**

No. Agent Skills, the packaged capabilities for jobs such as building presentations, require code execution, since Claude runs the Skill's code to produce the result. Two more conditions apply beyond `container.skills`: the request enables the code execution tool in `tools`, and `model` names a model that supports that tool. This Python SDK call meets both:

```python
response = client.messages.create(
    model="claude-opus-5-6",
    max_tokens=16000,
    container={
        "skills": [{"type": "anthropic", "skill_id": "pptx", "version": "latest"}]
    },
    messages=[
        {
            "role": "user",
            "content": "Create a presentation about renewable energy with 5 slides",
        }
    ],
    tools=[{"type": "code_execution_20260521", "name": "code_execution"}],
)
```

Before substituting another model, confirm that it supports the code execution tool.